**Why a browsing run uses more tokens than the toolset overhead**

An accessibility tree sent back after a page read, a block of page text, or a list of console or network entries each takes up tokens as a text tool result. A screenshot or zoomed image placed in a result is charged as image input. On the Claude API, these make up the additional token consumption of the browser use tool (`browser_toolset_20260801`), separate from the tokens spent on declaring the toolset.